The Anthropic Computer Use Demo README suggests precautions for minimizing the risks of computer use, a beta feature in which Claude controls a desktop computer. Three of them concern the environment. A dedicated virtual machine or container with minimal privileges is meant to prevent direct system attacks or accidents. Keeping sensitive data such as account login information away from the model is meant to prevent information theft. Limiting internet access to an allowlist of domains is meant to reduce exposure to malicious content.